**A letter to a new teammate: what to know before touching our Claude response handler**

Welcome aboard. You'll be working on the code that reads responses from the Claude Messages API, and refusals are where newcomers usually slip.

Start with the status code, because it tells you less than you'd expect. When a safety classifier declines a request, the HTTP status is 200. When Claude says no in its own words, the status is 200 as well, and the reply is ordinary text that triggers no fallback (a retry on another model). Only the classifier's decline carries `stop_reason: "refusal"`, so our handler branches on that field.

Next, throw away whatever a refused response contains. If the refusal came before any output, `content` is empty. If it came partway through, `content` holds the blocks produced up to that point, and they are incomplete. Both kinds use up rate limit. Our streaming path has to wait for the `message_delta` event, whose `delta` carries `stop_reason` and `stop_details`.

The rule I care about most concerns tools. You may see a `tool_use` block that is whole and well formed in a response that was refused afterward. In that case `refusal` has taken the place of `tool_use` as the stop reason, and the call must never be executed.

You'll meet refusal responses wherever we deploy, since they are stable on seven platforms: the Claude API, Amazon Bedrock, Amazon Bedrock (bedrock-runtime), Claude Platform on AWS, Claude Models on Google Cloud (Anthropic managed), Claude Models on Google Cloud (Google managed), and Microsoft Foundry.